# Dolly in Stages: From the Classroom to Personalized Learning

This outline follows the development of Dolly as told in Anthropic's customer case study, which gives no calendar dates for the stages.

**Leaving the classroom.** The people who went on to found Dolly were teachers. Frustrated by the repetitive administrative burden of the profession, they moved into software engineering roles. Owen Morgan is the company's co-founder and CTO.

**Seeing an opening.** The team recognized that the right AI model could automate the time-consuming but necessary parts of assessment. In Morgan's words, "The technology existed to give teachers their lives back."

**Building the product.** Dolly, a small education company, now helps UK teachers save time by using Claude in Amazon Bedrock for instant assignment grading, research-backed lesson content and detailed student progress reports. Underneath is a custom AWS Step Functions workflow for multi-stage prompting, with Amazon Bedrock handling model inference. Each focused step of a complex task gets a separate Claude prompt, a design that Morgan credited with better output quality and easier maintenance.

**Measuring the effect.** The case study reported 8-10 hours saved per teacher per week across multiple classes, along with a 60-70% reduction in marking time for digital quizzes and assessments.

**Planning what came next.** "Next, we're focusing on personalized learning at scale," Morgan said. The team envisioned Claude in Amazon Bedrock helping to generate fully personalized assignments from each student's ability, prior knowledge and engagement patterns. Support for inquiry-based learning was in development, with AI scaffolding open-ended questions and practical tasks aligned with proven educational frameworks.